`"permission_policy": {"type": "auto"}` fits in every place where Claude Managed Agents (beta) accepts the other permission policies. In the `default_config` of `agent_toolset_20260401` or of an `mcp_toolset`, it covers the whole toolset. In a `configs` entry, it covers one tool. A custom tool takes it in its own definition. No toolset defaults to `auto` in the API, so you set it explicitly. Amazon Bedrock differs: an agent or MCP toolset sent without a policy gets `auto`, or `always_ask` where `auto` isn't available.

```json
{
  "type": "agent_toolset_20260401",
  "default_config": {"permission_policy": {"type": "auto"}}
}
```